**Q: I just edited my Python MCP server's code. What's the routine for checking the change in the MCP Inspector?**

Use a four-step loop, and note that it includes a restart:

1. Make your changes to the server code.
2. Restart the inspector.
3. Test your tools immediately.
4. Verify the results.

The MCP Inspector is the browser-based tester that comes with the Python MCP SDK, and you start it from your activated Python environment with:

```bash
mcp dev mcp_server.py
```

For tools that modify data, verifying means running a read tool afterward to confirm the change was applied. The inspector's history of tool calls helps you repeat earlier operations as you test.